**When the other side sends back a marked-up contract and I have Claude for Word work on it, do I have to take Claude's edits as all or nothing?**

You don't. Claude for Word lists its edits to a counterparty's markup as tracked changes, and it gathers them in one place. The counterparty is the other side in the negotiation, and the markup is that side's set of changes to the document. From the list, you can accept or reject each of Claude's edits individually, keeping the ones you agree with and turning down the rest.